A low-code workflow builder at a property management firm offers a single box labeled "header" for its HTTP step. The developer automating workspace setup through the Claude Admin API tests with a short-lived token and will run the scheduled version with a stored key, and she wants one setting for both.

The `Authorization` header fits both credentials. An Admin API key, which is a stored secret for managing an organization, and an access token with the `org:admin` scope are both sent this way:

```
Authorization: Bearer <credential>
```

A key has a second option, the `x-api-key` header, which helps with tools that have a field for it. That option is for keys, so her token goes in `Authorization`. On Claude Models on Google Cloud (Anthropic managed) or Claude Platform on AWS, that platform's credentials are used instead of an Admin API key.